**Defaults in the Claude Enterprise MCP tunnel Helm chart, and what overrides them**

Four behaviors are in place before an engineer tunes the chart. Two of them disappear as soon as a list is added.

**Pod count.** `gateway.replicaCount` is 2 unless changed. The chart uses the word `gateway` for the pods as well as the proxy, and every pod contains a tunnel client and the proxy. An additional install of an existing tunnel sets the count so that all installs stay within three tunnel clients.

**Ingress.** The chart's NetworkPolicy blocks all incoming traffic to the pods, on the condition that the cluster's network plugin enforces it. Verify that condition, because the proxy accepts callers without authenticating them, and whatever reaches it reaches the MCP servers.

**Reachable addresses.** The proxy starts with the default private ranges. An `allowed_ips` list, under an `upstream` key beside `routes`, replaces those ranges and does not extend them. Fill it with the narrowest IPv4 ranges that cover the routed servers, which guards against server-side request forgery.

**Egress within the namespace.** Under the chart's egress policy, a default rule allows pods in the release's namespace. The first `mcpServers` entry ends that rule:

```yaml
networkPolicy:
  egress:
    enabled: true
    mcpServers:
      - {labels: {app: docs-mcp}, namespace: docs, port: 8080}
      - {cidr: 10.0.12.7/32, port: 9000}
```

Entries pick a server by labels, namespace, and port, or by CIDR and port. With the two entries above, an MCP server in the release's own namespace is no longer covered by the default rule, so it has to be listed as well.